The person who built the company network left last year, and Giorgos, now setting up Claude apps gateway for a publishing house, has no record of its IDs. The AWS walkthrough needs them for the shell variables `VPC_ID` and `PRIVATE_SUBNETS`.

Two AWS CLI commands recover them. He lists the VPCs first:

```bash
aws ec2 describe-vpcs
```

Then he lists the chosen VPC's subnets, which prints each subnet's ID, Availability Zone, and CIDR block in a table:

```bash
aws ec2 describe-subnets --filters "Name=vpc-id,Values=<your-vpc-id>" \
  --query 'Subnets[].{ID:SubnetId,AZ:AvailabilityZone,CIDR:CidrBlock}' --output table
```

From that output Giorgos picks two private subnets whose `AZ` values differ, because the gateway's internal load balancer needs subnets in two Availability Zones. Those two IDs go into `PRIVATE_SUBNETS`.